**Recognizing an answer cut short by the turn cap**

Sometimes a query reaches the tool-turn limit while Claude is still requesting more tools. The Ruby client in the Model Context Protocol (MCP) "Build an MCP client" tutorial does not discard its progress in that case: it leaves the final tool requests unrun and gives the user whatever text it has gathered. The limit is the constant `MAX_TOOL_TURNS`, and the sign that it was hit is the line `[Stopped after 10 tool-use turns]` in the output.